**Q: Can we validate an agent once when it's first seen, then fast-path its later grants? This is for self-hosted Claude Managed Agents.**

No. Your authorization server has to make every check on each request that carries a workload authorization grant, the signed JWT that the deployment trades for an access token. The reason is who controls the inputs: the deployment's users create agents and pick the MCP server, the scope, and the tenant (`aud_tenant`). Don't accept grants at all if there is a check you can't make, or if your authorization server or the MCP server serves several tenants. In those cases, have the deployment's operator ask their Anthropic account team first. Keycloak is the one exception for missing checks, through its dedicated setup guide.